Every month Kenji, a chief of staff, collects research summaries from several teams, and each one is laid out differently. He would like a single page in a fixed order, so the leadership team knows where to look.

The executive-briefing skill in Anthropic's claude-agent-sdk-demos repository, which turns research findings into executive-ready briefings, prescribes such a one-page template. The header carries the topic, the date and the audience:

```
EXECUTIVE BRIEFING: [Topic]
Date: [Date] | Prepared for: [Audience]
```

Five sections follow in this order: Bottom Line, Key Findings, Implications, Recommended Actions, and Risks & Considerations. The page closes with a footer:

```
Sources: [Brief citation list]
Contact: [Who to reach out to for questions]
```

The skill says to always follow this structure when creating executive briefings. Its order puts the conclusion first, in line with BLUF (Bottom Line Up Front).